**Refusal fallbacks on Bedrock, Vertex AI, Foundry or AWS**

*We call Claude through Amazon Bedrock with the TypeScript SDK, and another team uses Vertex AI. How do we get a backup model to take over on a refusal? Same `fallbacks` parameter?*

Not on those platforms. The server-side `fallbacks` parameter, a beta feature that makes the Claude API re-run a declined request on a fallback model within the same call, is unavailable on Amazon Bedrock, Vertex AI and Microsoft Foundry. For Claude Platform on AWS, Anthropic's docs don't list it. On all four, use the client-side alternative: register `betaRefusalFallbackMiddleware` on your TypeScript SDK client and leave `fallbacks` out of the request. That applies to your Bedrock client and to the other team's Vertex AI client alike.